`outreach-composer` runs in Step 3 of grow-pipeline, a skill in Anthropic's Small Business plugin. It writes against the prospect list the owner approved and uses the shared voice profile, which lets the copy match the owner's own voice. If no profile exists, one is built from 15 to 30 of the owner's own sent messages before a word of copy is written. Each prospect gets a grounded sequence in which the first message is under 120 words and every touch has a fresh reason to exist. The copy is run against what the skill calls the slop test before the owner sees it.